An old rule of thumb of about 750k words per million tokens overstates capacity on newer Claude models. That figure describes models that came before a tokenizer change. Since the change, 1M tokens corresponds to roughly 555k words, which is around 2.5M Unicode characters. The change arrived with Claude Opus 4.7, which introduced the current tokenizer. For smaller spans, the rough guide is 150k words for 200k tokens.